Claude Cowork, Anthropic's knowledge work agent, is presented by the company as different from most AI tools. Anthropic describes most AI tools as conversational: the user asks a question and gets an answer. In its June 5, 2026 article, Anthropic points out that converting that answer into something useful, whether a deck, a doc, a spreadsheet or an email, is still manual work. Claude Cowork lets the user delegate that step to Claude.